# Prompt review: asking Claude Cowork to sweep your messages

A colleague using Claude Cowork, with Slack, Microsoft Teams and Gmail connected, proposed this prompt:

```text
Check my Slack, Teams and Gmail and write replies.
```

It says nothing about grouping, sorting or length. The suggested prompt for a message sweep settles all three:

```text
Sweep my unread Slack DMs and mentions, Teams activity feed, and Gmail inbox from the last 24 hours. Group everything by topic, not by app. For each topic, tell me whether it needs a reply from me, needs reading, or is just FYI. Draft a reply for everything in the first bucket and keep each to three sentences or fewer.
```

**Comment 1: state the grouping.** One discussion frequently shows up as a Slack thread, a Teams ping and an email. The words "by topic, not by app" fold those three into a single item, so you answer once and not three times.

**Comment 2: sort by what you have to do.** The three buckets are needs a reply, needs reading and FYI. With them in place, and with drafts requested for the first bucket alone, Claude writes only where you would have typed something yourself. The other two buckets stay easy to skim. The short prompt gives Claude no such boundary for "write replies."

**Comment 3: cap the length.** "Three sentences or fewer" keeps each draft in your voice and ready for a quick edit and send. The cap guards against a full paragraph that you would never have written.